Finding one saved portfolio per meeting prep in an analytics platform such as BlackRock Advisor Center is the expected result and does not call for tidying. Each saved portfolio is the ground truth behind the figures of the prep that produced it. Such a platform is not a system of record, and its portfolios are designed as point-in-time artifacts, each capturing holdings at a given moment. That is the position taken by the `/pre-meeting` skill, which belongs to Anthropic's Claude for Financial Advisors plugin and assembles review prep documents for advisors.